**Where Claude Code remembers that you approved delivered settings**

After a user accepts an organization's server-managed settings in the security approval dialog, Claude Code stores that decision in the configuration directory. What gets stored is not the same for everyone, because it depends on which credential fetched the settings. To locate the directory, look in `~/.claude` by default; a different location is used only if the user has set `CLAUDE_CONFIG_DIR`.